**Getting access to Claude's reasoning from an application**

While debugging a prompt, an engineer may want to read how Claude reasoned about it; while building a live view, the same engineer may prefer to receive that reasoning as a stream. The Claude API supports both when adaptive thinking is in use. The reasoning is streamable, and the structures through which it is read are called thinking blocks.